**Required stoppage fields of the downtime record**

The claude-for-manufacturing plugin's downtime record requires these stoppage fields: `contract_version` (integer), `site`, `asset_id` (normalized) with its partner `asset_id_verbatim` (the identifier as originally written), `started_at`, `production_day`, `source_system` and `source_ref`. The `started_at` value must be a timestamp with a zone; naive timestamps are not allowed. `production_day` is the date the stoppage belongs to under the cross-midnight rule. Values from the contract's worked example:

```yaml
contract_version: 3
site: Fairview
asset_id: HAAS-VF4-02
asset_id_verbatim: "Haas VF4 #2"
started_at: 2026-09-08T09:12:00-04:00
production_day: 2026-09-08
source_system: breakdown_diagnosis
source_ref: "diagnosis/2026-09-08/HAAS-VF4-02"
```